The Claude Plugins API, which includes the Create Plugin endpoint (`POST /v1/organizations/plugins`) for uploading an organization-owned Plugin, is offered to Claude Enterprise organizations only. Two groups are excluded from it. Claude Platform organizations, also called Claude Console organizations, do not have access, and neither do organizations that have HIPAA readiness enabled.